# Briefing: What an `mcp_oauth` Vault Credential Does and Does Not Do

In Claude Managed Agents, a vault stores credentials that the platform uses on an agent's behalf. The `mcp_oauth` type authenticates an agent's connection to an MCP server. The points below draw on Anthropic's Sentry triage quickstart in the claude-quickstarts repository.

**How it is matched.** The credential's key is `mcp_server_url`. Anthropic attaches the token only when the session's agent has an `mcp_servers` entry with exactly that URL, so `mcp_servers[].url` on the agent and `auth.mcp_server_url` on the credential have to agree character for character. The Sentry quickstart sets both to `https://mcp.sentry.dev/mcp`.

**Where it is attached.** The token joins the connection outside the sandbox. The container never has it, which leaves a prompt injection no token to read.

**How it is sent.** The header is always `Authorization: Bearer <token>`. The other MCP credential type, `static_bearer`, uses the same form, and no field exists for choosing another scheme.

**What cannot change.** `mcp_server_url`, `token_endpoint` and `client_id` are immutable on the credential. That is why the quickstart re-authorizes by replacing the credential and not by updating it.

**What it does not restrict.** Hiding the token places no limit on the agent's actions. The agent can do anything that the OAuth grant and the enabled tools allow. The Sentry quickstart keeps both read-only. The grant approved on Sentry's consent screen covers **Inspect Issues & Events** and **Seer** only. The agent's `mcp_toolset` is fail-closed with four tools enabled, so tools that Sentry adds later do not appear.